Floor-plan images go into a real-estate listing tool, and Claude writes a description and an HTML brochure for each one. The developer evaluating it with the claude-api skill (`/claude-api build-eval`) wants reviewers to see those files, and has been recording absolute paths from his laptop.

What reviewers see depends on the report builder. The full viewer, `build-report.mjs`, already knows how to display artifacts: input PDFs and images, computer-use screenshots, generated HTML, SVG and plots, and files the model wrote. The runner only fills the attachment slot. The lite builder, `build-report-lite.mjs`, displays none of them. It links each trace file, and the reviewer opens the referenced paths directly.

In both cases every attachment's `ref` should be relative to the flow root, the `.claude/hillclimb/<flow>/` directory:

```json
{"kind":"html","ref":"baseline/out/case_3.html"}
```